**Finding the setting that makes Claude think before it edits**

Before each request in Claude Code, a freelance mobile developer named Jun pastes the line "don't change anything yet, just tell me what you'd do." A friend mentioned a built-in way to get that behavior, but Jun can't find where to switch it on.

The feature is Plan Mode, in which Claude researches the codebase without editing source files and comes back with a detailed plan. It lives in the Shift + Tab menu, the same one that cycles through Claude Code's permission modes. Jun presses Shift + Tab repeatedly and watches the status bar. Once the status bar reads "plan mode on", Plan Mode is active, and Jun can type the request as usual.